An architect complains to the studio's IT lead, Tomás, that a scheduled Claude task no longer reaches the drawings on her laptop. Tomás suspects someone changed an organization setting.

He can check in the Compliance API feed, `GET /v1/compliance/activities`. Inside a `ClaudeOrganizationSettingsUpdated` activity, an `updates` entry of type `computer_access_enabled` records a change to "Computer access". That setting decides whether members whose role allows it may let Claude reach the files, apps, and browser on their own computer from scheduled tasks, Claude on the web, or Claude for iOS and Android.

```json
{
  "type": "computer_access_enabled",
  "previous_value": true,
  "current_value": null
}
```

Null does not mean off here. A null `current_value` says the saved value was cleared, so the organization's default applies again. A null `previous_value` says nothing had been saved, so the default applied before the change.